**Claude Tag Activity Feed events**

Claude Tag Activity Feed events show which settings a change touched. That makes them a debugging aid for anyone working with the Claude Tag API, which is in beta and available to Claude Enterprise organizations only. They address the question of what changed. A separate step, reading what applies in a channel, addresses what is in effect by showing each setting and where it comes from.